**Q: MCP part of the Claude Academy Bedrock course: tools only, or more?**

More than tools. In the Claude Academy course "Claude with Amazon Bedrock", the Model Context Protocol (MCP) module also has lessons on resources, prompts and the client side. The lessons run in this order:

1. Introducing MCP
2. MCP clients
3. Project setup
4. Defining tools with MCP
5. The server inspector
6. Implementing a client
7. Defining resources
8. Accessing resources
9. Defining prompts
10. Prompts in the client

An MCP review follows those ten lessons, and the Quiz on Model Context Protocol closes the module. Resources and prompts each get two lessons: one on defining them, and a second on accessing resources or on prompts in the client.